Waiting will not remove a record about a security control from Anthropic's storage. Consider a control marked Accepted risk in claude.ai, with an end date and a written comment. The date arrives and nothing is deleted. An automatic ending has the same result, and so does the passing of the organization's custom conversation retention period. In all three events, the fields and the comment of the Security posture attestation are kept.